**`server_no_result`: the review went missing**

Dmitri wrote his retail company's gateway to keep only the fields it recognizes. His test in Claude Desktop asked the provider to judge Claude's action, yet no decision came back.

His diagnostic report shows a `no_verdict` line with reason `server_no_result`: part of the Auto mode review was dropped on the way, or the provider returned none. Dmitri compares what the gateway sent upstream and returned to the client with four parts that must pass unchanged: the `dangerous-tool-use-2026-09-03` or `dangerous-tool-use-2026-10-15` value in the `anthropic-beta` header, the `safeguards` request field, the `safeguard_results` response field, and each `tool_use` block's `id`. If everything passed, he treats it like `server_unsupported`. That means using a provider and model that run the review or, while Claude Code's built-in safety check hasn't ended, turning off **Server-side Auto mode checks** for now.